Multiplying an amount by its labour incidence and then dividing by a worker's daily cost gives man-days, called uomini-giorno in Italian. That labour-based calculation is how durations are obtained for a works schedule prepared in the manner of a contractor (impresa) or designer (progettista). According to the Claude marketplace listing of the Plintify plugin, the skill that applies it is named cronoprogramma, the Italian word for the schedule of works.